Suppose a developer is happy for an optimization loop to rewrite tool descriptions and adjust `effort` in a Claude-powered app, but wants the system prompt left as it is. Hill-climbing on an eval (iterating on the codebase against a fixed set of scored cases) captures that boundary in two columns: the permitted files and knobs go under "will change," and the system prompt goes under "won't touch." This two-column list is the scope table, part of the plan approved before edits begin.